# Specification: a dispatcher for custom, computer use and browser use calls from Claude

This component routes tool calls from Claude API responses to handlers. It is written in Python and works on parsed JSON dictionaries.

**When it runs.** Responses differ for client tools, which the application executes, and server tools, which Claude runs internally. The dispatcher acts when `stop_reason` is `tool_use` and processes every block of type `tool_use`. It skips `text` blocks, which may come first in the same response.

**What it reads.** From each block it takes `name` (the tool to run), `input` (the argument object, which conforms to the tool's `input_schema`) and `id` (the unique value that links a result to its call).

**Routing key.** Calls to members of the computer use or browser use toolset also carry `toolset_name`, either `"computer"` or `"browser"`, and their `name` is the member, for example `screenshot` or `navigate`. Routing uses both fields.

```python
def dispatch(block, handlers):
    toolset = block.get("toolset_name")
    handler = handlers[(toolset, block["name"])]
    result = {
        "type": "tool_result",
        "tool_use_id": block["id"],
        "content": handler(block["input"]),
    }
    if toolset is not None:
        result["toolset_name"] = toolset
    return result
```

`handlers` is the application's own table, with custom tools registered under a toolset of `None`. Error handling is omitted from the listing; a failed tool still gets a result, marked with `is_error` set to `true`.

**Echo requirement.** The conditional at the end of `dispatch` copies `toolset_name` into the result. The API rejects a member result that lacks it.

**Handler output.** Computer use member handlers return only `text` and `image` blocks. Browser use member handlers return those types and may add a single `browser_state` block. The browser members that manage tabs return the `browser_state` block and nothing else.